So that every new task can find a plant's configuration, a user setting up the Claude for Manufacturing plugin can answer a plain "yes" when asked to approve the profile draft, which saves the files together with both private pages. A second option is worded "yes, folder only". Claude is told to present these two choices in the approval ask at Step 11 of the `onboarding` skill, the step that writes the plant's profile.